Haloo Trademark Clearance, listed in the Claude marketplace, generates two outputs for every search, according to Haloo's listing. The first is a ranked retrieval set, meaning the retrieved trademark results in ranked order, with conflict scores. The second is an editable clearance memorandum that contains a stoplight risk assessment, key citations, and jurisdiction-specific legal analysis.